**Can I use my Admin API key to fetch a service account?**

*The path starts with `/v1/organizations/`, so I figured my Admin API key would cover `GET /v1/organizations/service_accounts/{service_account_id}`. Am I right?*

No. The Claude API's Get Service Account endpoint does not accept Admin API keys. It requires an OAuth access token carrying the `org:admin` scope, sent as a bearer token in the `Authorization` header. There are two ways to obtain one: run `ant auth login --scope org:admin`, or get the token through a workload identity federation rule. Once you hold that token, the endpoint retrieves the service account (a named non-human identity in your organization) whose `svac_...` ID you put in the path.